**The auto mode permission classifier in Claude Code 2.1.210**

Auto mode is a permission mode in Claude Code, Anthropic's agentic coding tool, and it relies on a permission classifier. Claude Code 2.1.210 changed the default model for that classifier to Sonnet 5 for external sessions. The choice is validated on the session's first request, and it is then pinned, so it remains in place for the rest of that session.